**Where does my focus go when I hit Escape while typing in Claude Docs? I keep losing track of it.**

It usually lands on the doc tabs button, which sits at the start of the doc's toolbar above the text. Doc tabs are the tabs inside a doc. From there, the Left and Right arrows move between the toolbar's buttons, Home and End go to the first and last, and Return (Enter on Windows) uses the button you're on.

An exception applies to a doc you can only view or comment on when the list of doc tabs is shown beside the text. There, Escape from the text goes straight to that list.